**Fine print for Skills on Foundry?**

*Just the caveats, please. Claude, Microsoft Foundry, Agent Skills.*

There are two. First, Agent Skills on Microsoft Foundry apply to Hosted on Anthropic deployments only. Second, the endpoint that downloads a skill version is not supported on Foundry:

```
GET /v1/skills/{skill_id}/versions/{version}/content
```

Within those limits, Skills are available on Foundry through the Messages API, and on all models. Requests follow the usual Messages API pattern: each Skill's `type` and `skill_id` go in `container.skills`, and the code execution tool is included so that the Skills have a container to run in. Any tooling of yours that calls the download endpoint needs another plan on Foundry.